A team checking which legal terms apply before letting users sign in or pay with a Claude account should look at its existing agreement with Anthropic, such as the Commercial Terms of Service, and at the Service Specific Terms as well. Those documents govern Claude Platform OAuth, which Anthropic provides as prerelease software labeled a Beta Service. During the beta, its behavior, parameters, and endpoints can change.